**Does a browser tool call tell me who triggered it? My understanding is that it isn't always the model itself.**

Your understanding is right, and the block does record it. Browser tool-use blocks in the Claude Messages API, which are the `tool_use` blocks with `toolset_name: "browser"`, have a field named `caller` of type `ToolUseCaller`. It states which party invoked the tool call. There are two possibilities: the model made the call directly, or a server tool made it on the model's behalf.

The field appears on blocks such as `BrowserReadPageToolUseBlock` and `BrowserScreenshotToolUseBlock`, alongside `type`, `id`, `input`, `name` and `toolset_name`.